# One calendar agent, two Python programs: a side-by-side reading

The same scheduling agent on `claude-opus-5-6` can be written with a manual loop around `client.messages.create` or with the Anthropic Python SDK's beta tool runner, `client.beta.messages.tool_runner()`, which operates the loop itself.

**Declaring the lookup tool.** The manual program uses a dictionary:

```python
{
    "name": "list_calendar_events",
    "description": "List all calendar events on a given date.",
    "input_schema": {
        "type": "object",
        "properties": {"date": {"type": "string", "format": "date"}},
        "required": ["date"],
    },
}
```

The runner program uses a function decorated with `@beta_tool`, which returns a `json.dumps(...)` string:

```python
@beta_tool
def list_calendar_events(date: str) -> str:
    """List all calendar events on a given date.

    Args:
        date: Date in YYYY-MM-DD format.
    """
    return json.dumps(
        {"events": [{"title": "Existing meeting", "start": "14:00", "end": "15:00"}]}
    )
```

**Declaring the booking tool.** For `create_calendar_event`, the manual schema lists `"required": ["title", "start", "end"]`. The decorated function declares `title: str`, `start: str` and `end: str` without defaults, and marks the optional inputs as `attendees: list[str] | None = None` and `recurrence: dict | None = None`. Its docstring's `Args:` section supplies what the types omit, namely ISO 8601 times and the `frequency` and `count` keys inside `recurrence`.

**Running the tools.** The manual program iterates over every `tool_use` block in `response.content`, collects one `tool_result` per call, and appends both turns to `messages`. The runner program contains no such loop.

**Output.** Asked to check March 30, 2026 and then book a planning session that avoids conflicts, both programs are expected to print: "I checked your calendar for Monday, March 30 and found an existing meeting from 2pm to 3pm. I've scheduled the planning session for 10am to 11am to avoid the conflict." The runner program gets there in roughly half the lines.